Hannah and Wei work at the same biotech company and want Claude to know their company name and benefits without being told each time. Hannah uses Cowork, Anthropic's agentic desktop application, and Wei uses Claude Code. Anthropic's HR Plugin is personalized with a file named `settings.local.json`, and its location depends on the product.

In Cowork, Hannah saves the file in any folder that she has shared with Cowork via the folder picker, and the plugin finds it automatically. In Claude Code, Wei saves it at a specific path:

```
human-resources/.claude/settings.local.json
```

The file holds details about the company, its benefits and its compensation. Creating it is optional. If `settings.local.json` isn't configured, the HR Plugin asks for the information interactively.